Rocket's process for choosing Claude models began on Claude's chat interface, according to Anthropic's case study. CEO Vishal Virani ran the same basic prompt across models and learned which one to use for which kind of query, when to use deep thinking mode and when to turn it off. The website-generation company then moved to the API. There it built an internal evaluation tool in which engineers run permutation combinations of model settings, score results side by side and vet code quality.